The last three months are the current focus of insights coverage in the Claude plugin that searches Franklin Templeton's published investment insights. Responses from that plugin come with source links, dates and disclosures where these are available. Both points are stated in the Claude marketplace listing for the connector, which goes by the name Franklin Templeton Funds and Insights.